**`user_message_uuid` on turns Claude Code starts itself**

`user_message_uuid`, the TypeScript Agent SDK field that echoes the `uuid` of the message a turn answers, is absent at first when Claude Code generated the turn's prompt itself, because such a turn answers no message of yours. Continuations of interrupted turns follow separate rules. The situation changes if Claude Code picks up a regular message of yours, one without `isSynthetic: true`, between tool calls: the turn answers that message from then on and echoes it. The pickup echo requires Agent SDK v0.3.265 or later; earlier versions echo nothing on these turns.